**What to put on the requests that investigate a bucket event**

Investigating an `external_storage.failed` or `external_storage.recovered` event from Claude API organization webhooks, a beta feature, involves two Admin API calls: one reads the customer-owned storage bucket, and the other lists workspaces to see which use it. For the bucket call, bring either an `org:admin` token or an Admin API key. With the bucket ID from an event filled in, it looks like this:

```
GET /v1/organizations/external_storage/estrg_01SDCCSbTxrXDpWc1phhtcfK
anthropic-beta: efs-2026-10-01
```

The second line belongs on the workspace listing too, since both calls need the `anthropic-beta: efs-2026-10-01` header.